**I'm about to update OpenSSH on my server so Claude Desktop stops complaining about SSH key exchange. My DSA login key has worked for years, so I can sort out keys afterward, right?**

No, handle the key first. An updated server can refuse DSA keys, so add an ECDSA key before you update OpenSSH. On your computer (in PowerShell on Windows), create one with `ssh-keygen -t ecdsa -b 384`, accept the default file name, and enter `n` if asked to overwrite a file, using your existing `id_ecdsa` key instead. Load it with `ssh-add`, add the line in `id_ecdsa.pub` to the server account's `authorized_keys`, and check it with `ssh <host>`. Leave the DSA key where it is, including in your SSH agent, which may hold your only copy. During the update, keep one login open until a second works.